Context7 is a listing in the Claude marketplace, found at claude.com/marketplace/plugins/context7-connector. Its tagline reads "Up-to-date docs for LLMs and AI code editors," where LLMs means large language models. The page carries an "Add to Claude" link, which opens in a new tab and is how a user adds Context7 to Claude.